**Q: If one of my connected tools is down Monday morning, I figure report-pack holds the report until the data is complete. Do I have that right?**

No, the pack still ships. The report-pack skill in Anthropic's Small Business plugin says never to skip a scheduled delivery because data was incomplete, and a scheduled run happens whether or not every connector is healthy. When a source is down, the `report-builder` skill marks the affected metric "n/a" and names that source. The skill's reason is that a pack with one gap and a note is useful, whereas a silent Monday reads as the plugin being broken, and the owner stops expecting the report.